A developer at a penetration-testing tools company is building an internal screen where reviewers read the exact exchange that Anthropic asked them to investigate. She has the case record but needs the prompt and the answer.

Enterprise Frontier Safeguards (beta) on Claude Platform provides this as a Transcript: a readable JSON copy of one message, meaning the prompt and Claude's response. A Safety Case, which is Anthropic's request to investigate a set of messages, is a file in the team's Case bucket. Its `transcripts[].object_key` value gives each Transcript's location.

Each Transcript has these fields:

- `id`: the message ID
- `request` and `response`: the message in Messages API format
- `request_time`: when Anthropic recorded the message
- `organization_uuid` and `workspace_uuid`: who sent it
- `source`: where the message came from
- `schema_version`: the format's version

Her screen must handle an empty answer pane, because `response` can be `null`.